**`experimental.cacheTtl` in Claude Code agent frontmatter**

`experimental.cacheTtl` is a field for agent frontmatter that Claude Code added in version 2.1.248. It sets a prompt cache TTL (time to live) for one agent and accepts two values, `"5m"` or `"1h"`. The field is a fallback: Claude Code uses it when no subagent TTL setting is configured, so it does not apply where such a setting is already in place.